**We turned off user plugin uploads in Claude Desktop on 3P, so I assumed that restriction follows the user however they sign in. Right?**

No. The managed-configuration key `userPluginUploadsEnabled`, which decides whether users may add their own plugins, applies only while the app runs in third-party mode. A user who picks Claude.ai on the sign-in screen can leave third-party mode, and the key does not apply outside it.

To keep users from leaving third-party mode at sign-in, look to a different key, `deploymentMode`. An administrator who relies on `userPluginUploadsEnabled` being off should therefore review `deploymentMode` as well, since the plugin key by itself doesn't prevent the Claude.ai sign-in choice.